**Q: Experienced dev here. In "Ship Your First Managed Agent", where does the coding agent get call shapes and constants, and how much code may it touch per part?**

Both answers start in `agent.py`. In this workshop from Anthropic's anthropics/cwc-workshops repository, that file holds stub functions that `raise NotImplementedError`, grouped into four parts. The comments on each stub give the exact call shapes along with values that cannot be looked up: model constants, mount paths and the beta header. `AGENTS.md` tells the coding agent to use them as written.

Scope is narrow. The coding agent implements only the requested part's functions, plus the small additions that the comments name in earlier functions. Those additions are the roster in `setup_agent()`, the memory resources in `start_session()` and the second skill.